A host for the merchant agent in Anthropic's `commerce-agents` repository can save the conversation list as is after a turn, because the turn only appends and leaves earlier entries unedited. The appended items are a system message holding the store context, memory facts and clock, and then the turn's assistant messages and tool results. On the way in, the list has to end with the operator's message. A model before 5.5 gets a different loop, so this description does not cover it. The list in question is the `messages` argument in `agent.stream_turn(messages, session, state)`, a method of `MerchantAgent` in `merchant_agent_runtime`.